**Q: I'd like to click around in tinyshop instead of only reading the code. How do I start its web page, and how does it know who I am?**

The tinyshop sample in Anthropic's claude-cookbooks repository, at `managed_agents/example_data/pr_review/tinyshop`, documents this command in its `RULES.md`:

```
python -m tinyshop.web --port 8000
```

It serves one page on 127.0.0.1, with the same demo data every time. The page calls the shop's API as JSON, and it says who is signed in by means of the `X-User` header. Rules 29 to 35 of `RULES.md` describe how that page must behave.